Which custom tools should the SDK run, and should an idle timeout apply? A Go program answers both questions when it creates the session tool runner for a Claude Managed Agents session. The tools go into a slice, here containing only `runTests`. Disabling the idle timeout takes a pointer to `time.Duration(0)`. Those settings are the `Tools` and `MaxIdle` fields of `anthropic.SessionToolRunnerOptions`, passed as the last argument to `NewToolRunner`.

```go
opts := anthropic.SessionToolRunnerOptions{
    Tools:   []anthropic.BetaTool{runTests},
    MaxIdle: anthropic.Ptr(time.Duration(0)),
}
runner := client.Beta.Sessions.Events.NewToolRunner(runCtx, session.ID, opts)
```